A plumbing contractor has used the same email and accounting apps for years and stops reading the moment someone explains them to him in brochure language. The smb-onboard skill in Anthropic's Small Business plugin tells Claude to describe the capability rather than pitch the platform when it recommends connections.

The skill's reasoning is that owners already know what HubSpot, QuickBooks, Gmail and Calendar do. A recommendation that reads like a product page, such as "HubSpot — One place for every lead, customer, deal, and conversation…", lands as an ad rather than advice, and the owner tunes out exactly when their attention is needed. The preferred wording speaks of functions instead: "For customer follow-up, the two pieces I'd want are a CRM and your inbox." A CRM is the tool that holds leads and customers.